**I'm skeptical. If Claude invents the test cases for an AWS coding prompt, what do they actually look like?**

In the Claude Academy course "Claude with Amazon Bedrock", the generated evaluation dataset contains realistic AWS tasks. Examples include extracting account IDs from ARNs, writing JSON schemas for EC2 configurations, and creating regex patterns for S3 bucket names. They came from a generation prompt that asked for AWS-related tasks requiring Python, JSON, or regex solutions, limited to work solvable with a single Python function, a single JSON object, or little code. One task is worded "Create a Python function to extract the AWS account ID from an ARN". The course generates only three test cases, which works for initial development, while production evaluation needs significantly more examples with greater variety.